**Q: Thinking blocks are just part of the history, so any Claude model can read them back, right?**

Not the ones written by Claude Fable 5.1 or Claude Mythos 5.1. With their launch on September 1, 2026, a thinking block (the content block holding the model's reasoning) from either model was preserved across turns only for the model that produced it or for a newer model. When you replay such a block to an earlier model, the API drops it.

Direction is what matters. If Claude Fable 5.1 wrote the reasoning and the next turn goes to Claude Fable 5.1 again or to something newer, the block is eligible to be kept. If the next turn goes to its predecessor, Claude Fable 5, the block is dropped and never reaches that model.